**I assumed the MCP Inspector kept a permanent log of my tool calls, but after I reconnected they were all gone. Bug?**

That is expected behavior. The **History** panel in the Tools tab of the MCP Inspector web client belongs to the session, so disconnecting or switching servers clears it. It isn't unlimited either: it keeps up to 20 runs per tool.

While the session lasts, you'll find the panel below the tool's form and result. Each call you make is listed with its outcome, time and duration. Expand a run to see the arguments that were sent and the full result envelope that came back. If you need a particular result later, look at it before you disconnect or move to another server.